# Decision guide: how far to take decision logging in Claude Cowork

Claude Cowork can turn threads into entries in a running decision log. Connectors, projects, shared skills and scheduled tasks each answer a different need.

| Situation | What to use | Reason |
|---|---|---|
| The conversations live in tools that Claude should use directly | A connector for each tool | Claude is more powerful working directly with your systems, and you control permissions and access. |
| The team logs decisions regularly | A project created from the `Decisions/` folder | The log format stays attached. |
| Several people capture decisions | A shared custom skill such as `/decision-log` | The log stays consistent whoever writes the entry. |
| Decisions get buried in long threads | A scheduled task that runs the skill | Threads marked as decided are captured automatically. |

**Sharing the skill.** A `/decision-log` skill is one that you save from your own work with Claude. It holds the entry format, the sign-off rules and the log location. Teammates who receive it can convert a thread into a log entry in the same way that you do.

**Scheduling the skill.** A request like this one sets up automatic capture:

```
Set up a scheduled task for weekdays at 5pm: check #marketing-ops and #leadership for threads with a :decided: reaction since the last run, run /decision-log on each, and append to decision-log.md in Decisions.
```

One condition affects this choice. If `Decisions` is a folder on your computer, the machine must be on and awake, with the Claude desktop app open, for Claude to reach it during the run.